**Q: I've done plenty of comp write-ups. My understanding is that Anthropic's initiating-coverage skill wants indirect competitors covered as well as head-to-head rivals. True?**

True. The quality standards for competitive analysis in Task 1 (Company Research) of the initiating-coverage skill, part of Anthropic's financial-services repository, require analyzing 5-10 specific competitors and including both direct and indirect ones. Direct competitors have the same products or markets, and indirect competitors offer substitute solutions.

Beyond the list itself, the analysis must assess relative positioning on key dimensions and identify the company's competitive advantages and its vulnerabilities. Specific data and examples have to support those judgments.